**Identity providers that won't let Claude Desktop register itself**

Some identity providers accept only OAuth clients that an administrator has created. For a managed MCP server behind one of them, the working setup is a public client with redirect URI `http://127.0.0.1:53280/callback`, the entry's **OAuth** menu on **Bring your own client**, and the client's ID in **Client ID**. Leaving the menu on **Auto-register** makes the connection fail. `main.log` may then record that the authorization server does not support dynamic client registration, or the user may see "Couldn't connect to {server} because it doesn't support automatic client registration".